**Briefing: planning a Zoom Cobrowse deployment for customer support**

*Subject.* The Zoom Cobrowse SDK allows support agents to view and assist customers' browsers in real time, with privacy controls for sensitive data. This briefing summarizes what the partner-built Zoom plugin for Claude, kept in the GitHub repository anthropics/knowledge-work-plugins, says in its customer support co-browsing guide about cost, operating practices and the order of work.

*How it is priced.* According to the guide, usage is paid per cobrowse minute, and SDK Universal Credits are required. It refers readers to zoom.us/pricing/sdk for Zoom's pricing details.

*What it might cost.* The guide offers one estimate. A volume of 100 sessions a day, at an average of 10 minutes each, comes to 1,000 minutes a day, which it puts at roughly $30-50 daily. The figure depends on the plan.

*Practices to plan for.* Five best practices are named:

1. Clear privacy disclosure
2. Selective masking
3. Session logging
4. Agent training
5. Customer consent

*Order of work.* The guide's next steps begin with a review of the Get Started Guide. The team then sets up the auth server using JWT authentication, the server being the component that generates tokens for customers and agents. Integration of the customer page comes third and deployment of the agent portal fourth. Testing privacy masking, the feature that hides sensitive customer data from agents, is the fifth and last step on the list.